**Worked example: an English-language presentation over Zoom RTMS**

Suppose a developer is handling a Zoom meeting in which a presenter speaks English over static slides while attendees type in chat. The example values in the RTMS media types reference of the Zoom plugin, a partner-built plugin in Anthropic's knowledge-work-plugins repository, fit this case. These blocks come from its `mediaParams` configuration object:

```javascript
video: {
  codec: 7,         // H.264
  resolution: 2,    // HD 720p
  fps: 25,
  data_opt: 3       // Single active speaker
},
deskshare: {
  codec: 5,         // JPG
  resolution: 2,    // HD
  fps: 1
},
transcript: {
  content_type: 5,  // TEXT
  src_language: 9,  // English
  enable_lid: false
}
```

For the camera feed, the `video` block asks for H.264 at HD 720p and 25 frames per second, and `data_opt: 3` selects the single active speaker.

The slides fall under `deskshare`, the screen share block. It requests JPG images at HD resolution, one frame per second, a low rate suited to slides.

Speech is covered by `transcript`, whose content type 5 means text. Language ID 9 is English. Language Identification (LID), the feature that switches language automatically, is enabled by default, so the example sets `enable_lid: false` to hold the transcript to English.

Typed messages arrive through the `chat` event, whose callback receives `text`, `userName` and `timestamp`:

```javascript
RTMSManager.on('chat', ({ text, userName, timestamp }) => {
  console.log(`[Chat] ${userName}: ${text}`);
  saveChatMessage(userName, text);
});
```

Each in-meeting message is logged with the `[Chat]` prefix and the user name, then stored through `saveChatMessage`.